`/claude-api preserved-thinking-migration` gets offered during latency work under one condition: the code of a Claude API loop has been read and found to edit, trim or reorder earlier messages, `system` or `tools` between calls. `/claude-api latency-optimize` points to the place where the change happens and makes the offer a single time. If the developer accepts, the migration continues in the session already under way. When the loop changes none of those things, that is reported and there is no offer.